An unintended-early finding, meaning code reachable earlier than intended, becomes a gating candidate when two conditions hold: the default configuration reaches it, and no default functionality uses it. Stage 2 does the marking, and the gating itself belongs to stage 1, Default Attack Surface Reduction. This link between the configuration-independent reachability map and the gates is how the first two stages of the Claude Security plugin's attack-surface-analysis pipeline compose.